Suppose a record of a security sign-off shows up several days after the sign-off happened. The architect of a log pipeline at a used-car listing site realizes that his frequent poll, which looks only a few hours back, would never notice it.

Claude Platform's pattern for sending Security posture activities to a SIEM (security information and event management system) uses two schedules against the Compliance API Activity Feed. The frequent run re-reads 4 hours. Once a day, the same loop runs with a 15-day look-back window instead:

```text
query = activity_types[]=org_security_control_attestation_updated
      & created_at.gte={now - 15 days}
      & order=asc
      & limit=5000
```

Paging with `after_id` and `last_id` and deduplicating on `id` work exactly as in the short run. This daily re-read also catches an activity that becomes queryable up to 14 days after its `created_at`. It is added to the 4-hour runs and does not replace them.